A developer adding Claude account login to a recipe-planning website has exchanged an authorization code and is trying to pull the user's details out of the `access_token` in the reply. That is the wrong field. With signing in with Claude, a Beta Service whose endpoints and behavior can change, the person's details travel in the ID token, a signed JWT returned as `id_token` when the granted scopes include `openid`.

The token response does include an access token, along with three companions:

| Field | Value |
| --- | --- |
| `access_token` | Expires after 1 hour |
| `token_type` | `Bearer` |
| `expires_in` | `3600` |
| `scope` | The scopes that were granted |

Sign-in makes no use of the access token. The recipe site can read `scope` to see what was granted, then validate the ID token and take the person's identity from its claims.